**Worked example: matching a project to the Extend plugin's tools**

Suppose a small team receives orders in mixed formats and wants the line items from each one. The Extend plugin for Claude addresses this kind of task: its Claude marketplace listing says that it pulls fields, tables and line items out of PDFs, images, Office files and spreadsheets. The listing also describes a progression in which users build reusable extractors, classifiers and workflows, test them on real documents, and then run them at scale in their Extend workspace. The team can sort the plugin's tool names by those stages.

**Build.** An extractor is the reusable component for pulling data out, and the matching tool is `create_extractor`. If the incoming files are of several types, the team would look to `create_classifier`, and the plugin also includes `classify_document`. If files arrive as bundles, the relevant creation tool is `create_splitter`. For a workflow, the tool is `create_workflow`.

**Test.** The listing speaks of testing on real documents, so the team would use its actual orders. The plugin's evaluation tools are `create_evaluation_set`, `add_evaluation_items` and `delete_evaluation_item`. By their names, the first creates an evaluation set, the second adds evaluation items and the third deletes one.

**Run.** According to the listing, running at scale takes place in the user's Extend workspace. The plugin's tool for deploying a version of a workflow is `deploy_workflow_version`.